**`request_source` on `workspace_spend_limit_updated`**

`request_source` is a field of the `workspace_spend_limit_updated` activity, which the Claude Compliance API returns from `GET /v1/compliance/activities` when the amount of a workspace-level API spend limit has changed. It takes one of three string values: `"admin_api"`, `"console"`, or `"unspecified"`. The field is optional and nullable, so an activity may leave it out entirely or set it to null.